**Q: The Zoom plugin's Windows sample takes one YUV420 buffer. How does it find the Y, U and V values for a given pixel?**

The conversion sample in the UI Integration Guide for Zoom Video SDK Windows (partner-built Zoom plugin, Anthropic's knowledge-work-plugins repository) treats the buffer as three consecutive planes. Y is read at index `y * width + x`. U and V share a chroma index, `(y / 2) * (width / 2) + (x / 2)`. The U plane begins at offset `width * height`, and the V plane follows it at `width * height + (width/2)*(height/2)`.

```cpp
int yIndex = y * width + x;
int uvIndex = (y / 2) * (width / 2) + (x / 2);

int Y = yuvData[yIndex];
int U = yuvData[width * height + uvIndex];
int V = yuvData[width * height + (width/2)*(height/2) + uvIndex];
```